A courier firm cleans up messy delivery addresses with the Claude API and cut over to a cheaper configuration last month. The developer now has to show that the savings predicted by the eval were real.

Confirmation comes from the usage and cost reports after cutover, and it works only where the traffic is attributable. If the address cleaner shares an API key with the firm's other tools, that caveat applies to the confirmation read too.

The before and after periods also have to be comparable:

- Both are read from the same API.
- Both use the same bucket width, the time span that each report row covers.
- Each period starts and ends on bucket boundaries.
- `ending_at` falls at or before a `data_refreshed_at` value that the developer has already seen.